# Configuration review: server-wide web limits on self-hosted Claude Managed Agents

A teammate proposes this addition to the YAML settings file of a self-hosted Claude Managed Agents server. The stated goal is to prepare limits for the `web_search` and `web_fetch` tools now and enable the tools later.

```yaml
web_tools:
  allowed_domains:
    - example.com
  blocked_domains:
    - example.org
```

**Finding 1: the two lists can't be combined.** `web_tools.allowed_domains` restricts agents to the listed domains and their subdomains. `web_tools.blocked_domains` blocks the listed domains. A server uses one or the other. Since the team wants agents confined to `example.com`, the allowed list stays and the blocked list goes:

```yaml
web_tools:
  allowed_domains:
    - example.com
```

Subdomains such as `docs.example.com` are covered by that entry.

**Finding 2: this change enables the tools.** The author left out `enabled: true` and expected the tools to remain off. Adding any of `web_tools.allowed_domains`, `web_tools.blocked_domains` or `web_tools.max_content_tokens` also turns on web tools. Applying the file gives agents web access, with limits that cover every agent on the server.

**Finding 3: existing agents need an audit.** The server refuses to save an agent that conflicts with these limits, for example one that lists a domain outside the allowed list. Any agent that already exists and conflicts should be updated before sessions are started with it.

**Finding 4: the description overstates the effect.** The change note says that searches will be confined to `example.com`. Domain lists place no limit on search queries, and each query is still sent to the search service. The note should be corrected.